**Customizing error mapping and result wording in commerce-agents**

A deployment of an anthropics/commerce-agents agent that wants a `domain_error` mapping of its own, or different result wording, subclasses the tool executor for its role (`ShoppingToolExecutor` or `MerchantToolExecutor`) and passes the subclass in. The same option exists on each path: on the `ShoppingAgent` and `MerchantAgent` classes, on the SDK toolsets, and on the MCP servers' `build_server`. In every one of those places, the subclass is given through the `executor_class=` argument.